Priya maintains the integration that receives Claude Code Security's outbound webhook calls at a logistics company. Several colleagues touch the webhook setup, and she tracks their changes in a spreadsheet that nobody remembers to fill in.

The Claude Compliance API activity feed, `GET /v1/compliance/activities`, already keeps this history. Four activity types cover a Claude Code Security outbound webhook:

- `claude_code_security_webhook_created`
- `claude_code_security_webhook_updated`
- `claude_code_security_webhook_deleted`
- `claude_code_security_webhook_secret_updated`

Priya passes these values in the `activity_types[]` query parameter, which cannot be combined with `exclude_activity_types[]`. All four types have a required `actor` and a required `webhook_id`, so she can group records by webhook and see who acted. The `scan_project_id` field is optional and nullable on all four, so her script has to handle records where it is missing or null.